**I added "Do not think, just answer" to my prompt so that Claude would stop leaking internal tags. Surely that helps?**

It works against you. An instruction that tells the model not to think makes those tags more likely, so delete that line and any others like it. This applies to Claude Opus 5 with thinking turned off (`{"type": "disabled"}`), where tool calls, `<thinking>` and other internal tags can show up in the text, and it applies equally to Claude Sonnet 5.5 with `{"type": "between_tools"}`.

Removing such instructions is the step to take when thinking has to stay off. If your Claude API requests can allow thinking, the first fix to try is adaptive thinking, `{"type": "adaptive"}`, at a lower effort level.